# Code review: two members of a browser driver

The submission below is part of a driver for the beta browser toolset (`browser_toolset_20260801`) in the Anthropic TypeScript SDK. The class extends `BetaAbstractBrowserToolset20260801`, and `this.backend` is the author's own browser client.

```ts
protected override async navigate(ctx: BetaToolsetCallContext, input: Beta.BetaBrowserNavigateInput) {
  try {
    const page = await this.backend.goto(input.url, input.tab_id);
    return { url: page.url, status: page.status, title: page.title };
  } catch (err) {
    throw new Error(String(err));
  }
}

protected override async left_click(ctx: BetaToolsetCallContext, input: Beta.BetaBrowserLeftClickInput) {
  Object.assign(input.target, this.backend.resolve(input.target));
  await this.backend.click(input.target, input.tab_id);
}
```

**The address is passed through raw.** `input.url` is whatever the model wrote, or one of the words `back`, `forward` and `reload`. Interpret it as your `urlPolicy` does: prepend `https://` when there is no scheme, and refuse schemes you don't intend to open, such as `javascript:`, `view-source:`, `data:` and `file:`.

**`String(err)` leaks.** The model reads the text of a `ToolError` or any other exception unredacted, and the run carries on. Use a fixed phrase with no paths or URLs, and do the same in `download_failed.error`. A `ToolsetUsageError`, which marks a mistake in your code or options, behaves differently: it propagates and stops the run.

**`Object.assign` edits the message history.** Nested values like `input.target` are shared with it. Build a replacement value instead of mutating. If you ever merge `input` recursively into another object, skip `__proto__`, `constructor` and `prototype`, since those keys reach you as the model sent them.

**`target` is never validated.** The SDK verifies only that `navigate`'s `url` is a string and that `file_upload`'s `paths` and `document_ids` are lists of strings. Throw `ToolError` for missing or malformed fields, and for a `wait` or `hold_key` `duration` beyond what you support.